**What verifying RS256 tokens in a Python MCP server requires**

A Model Context Protocol (MCP) server written in Python that checks RS256-signed JWT access tokens needs three things: a server framework, an HTTP client for reading the authorization server's metadata, and a JWT library able to handle RS256. They come from the MCP Python SDK at version 2.2 or later, HTTPX2 at 2.5 or later, and PyJWT at 2.14 or later. RS256 is the reason PyJWT is installed with its `crypto` extra. One command adds all three:

```bash
pip install "mcp>=2.2" "httpx2>=2.5" "pyjwt[crypto]>=2.14"
```